Paging an on-call engineer for every replay of the same stale thinking block produces noise, because one history edit keeps failing on each later request of that conversation. What matters on Claude API models with preserved thinking, Claude Mythos 5.2 included, is whether a conversation broke and at which turn. Preserved thinking requires the conversation before a thinking block to stay as it was sent. Key the production alert to the conversation and fire it once, at the earliest `prefix_binding_mismatch` entry, ignoring how many follow.